`cmek_not_ruled_out` comes with one of two messages in the Claude Tag API (beta, available to Claude Enterprise organizations only). CMEK is short for customer-managed encryption keys, and braces stand for a part that varies:

```text
{field}: entries cannot be added through this API for an organization that may use customer-managed encryption keys
```

```text
this API stores no {credential or domain} for an organization that may use customer-managed encryption keys
```

Either way the status is `400`, and the request was a change to a Bundle. The organization uses CMEK, is approved for it, or has a setup in which Anthropic can't rule it out.